Questions about a paid campaign's landing page and offer point to conversion rate, and questions about ad creative and targeting relevance point to click-through rate (CTR). For cost efficiency there are two views: awareness is covered by cost per mille (CPM), and the full funnel by cost per acquisition (CPA). This mapping of question to metric appears in the paid search and social table of the performance-report skill, part of Anthropic's knowledge-work-plugins marketing plugin.